**Q: I'm setting up the Browser Toolset Quickstart from anthropics/claude-quickstarts on an Ubuntu box where Chromium came from snap. How does the quickstart find a browser, and will mine work?**

The Browser Toolset Quickstart needs a Chromium binary. It takes one from the `CHROME_PATH` environment variable, or from `google-chrome` or `chromium` on your `PATH`. Your snap build is the known problem case: Ubuntu's snap-packaged Chromium cannot open a profile under `/tmp`. The quickstart's README gives two fixes. You can install Google Chrome's `.deb` package, or you can point `CHROME_PATH` at a Chromium build that isn't packaged as a snap.